Take a large language model, fine-tune it (train it further on additional data) to be a helpful assistant, and train it with reinforcement learning from human feedback (RLHF). The result is more than a bare language model. Anthropic's AI assistant for life and work is based on a model that went through both kinds of training, and that assistant is Claude.